Minutes after a new storage bucket went live, the on-call engineer for a museum audio-guide app saw refused access attempts against it and suspected a broken policy. A colleague had just pressed **Test setup** in the Claude Console, the step that follows the Terraform apply for an Enterprise Frontier Safeguards (EFS) bucket on Amazon S3.

That test, and the checks that come later, try the IAM roles, and some of those tries are meant to be refused. They also read the bucket's configuration and write, read and delete one small test object under `verify/` or `safeguards-data/verify/`. The check for transcripts writes and deletes an object of its own under `transcripts/test-setup/`. Because checks continue after the first test, the engineer can expect to see the same activity again.